A `group.type` of `model_group` gives the Set Workspace Rate Limits endpoint, in Claude Platform's Rate Limits API, six standard limiter types to set: `requests_per_minute`, `input_tokens_per_minute`, `output_tokens_per_minute`, `input_tokens_per_minute_cache_aware`, `tokens_per_minute`, and `tokens_per_day`. Two more types cover fast mode: `fast_itpmca` for cache-aware input tokens per minute and `fast_otpm` for output tokens per minute. The fast mode pair is accepted where the list endpoints show those types for your organization. Setting workspace rate limits is unavailable on Claude Platform on AWS.